A 400 error that a HIPAA-enabled organization gets from the Claude Messages API may come from a header and not from the `thinking.type` setting. Switching thinking off is itself HIPAA eligible. The thing to look for is the beta header `thinking-display-titles-2026-12-01`: requests from such an organization are refused whenever they include it. The reason is that thinking titles fall outside HIPAA eligibility, so the header has to be removed from those requests.